**Sorting exercise: where each piece of context belongs under preserved thinking**

Claude Fable 5.1 on the Claude API runs a prefix check on replayed `thinking` blocks. Each block's `signature` records the conversation that came before it, and that earlier content must be unchanged when the block is sent back. Decide where these five items belong in a research assistant's requests, then read the answers.

**1. The current time, placed in the system prompt on every request.** This rebuilds the prompt each time and causes `system_rerendered` (kind `system_changed`). The same break follows from a cwd, an account line, flags, version strings, or memory and instruction files. Render the prompt once, store the bytes with the conversation, and replay them. Per-session facts go into the first turn, and changes go out as appended `role: "system"` messages on models that accept them (Claude Sonnet 5 does not).

**2. A session date in the opening user message, refreshed at midnight.** Stating it once is fine. Refreshing it is `first_message_rewritten` (kind `blocks_modified` or `blocks_removed`), and so is moving text out of that message later. Freeze the opening message and append a new one describing what changed.

**3. A live list of databases inside a search tool's description.** The tool name stays the same while its text changes, which is `tool_schema_changed` (kind `tools_changed`). Freeze each tool's text for the conversation and replay the definitions as sent.

**4. A style guide.** It belongs in a system message only if you alone control the file. If the user expects Claude to follow it, a user message works.

**5. Stored notes that the user wouldn't expect Claude to trust.** These go only in a `tool_result` block. That rule covers the first version as well as every update.